Samuel hears that a Claude Code plugin he relies on for his data work has a new release. He is unsure whether he already has it, so he reruns the install command, as he does with other tools, and wonders if that was enough.

Claude Code 2.1.277 (September 18, 2026) made this case clearer. Running `claude plugin install` on a plugin that is already installed began reporting when the marketplace, the catalog that offers the plugin, has a newer version. The message also names the command meant for the job:

```bash
claude plugin update
```

So Samuel reads the output of `claude plugin install`, and if it says a newer version is on offer, he follows it with `claude plugin update` for that plugin.